**Q: I put `allowManagedModsOnly` under `pluginConfigs` with the key `sec-default@builtin`, the same id I use in `prependPlugins`. Claude Code ignores it. Why?**

The short id doesn't work in `pluginConfigs`. Claude Code reads options for the built-in guard, its policy mod that checks users' mods (plugins that run code inside Claude Code), only from managed settings under `pluginConfigs`, keyed by exactly `cc-plugin-sec-default@builtin`. The `prependPlugins` list accepts `sec-default@builtin` as well, which is why your id works there and nowhere in the options block. These two keys show each form in a place where it is accepted:

```json
{
  "prependPlugins": ["acme-guard@acme-tools", "sec-default@builtin"],
  "pluginConfigs": {
    "cc-plugin-sec-default@builtin": {
      "options": { "allowManagedModsOnly": true }
    }
  }
}
```